**Check the host you landed on, not just the one requested**

Claude may ask for an address on an allowed domain:

```json
{
  "type": "tool_use",
  "id": "toolu_01D7FLrfh4GYq7yT1ULFeyMV",
  "name": "navigate",
  "toolset_name": "browser",
  "input": { "url": "https://example.com/go" }
}
```

A redirect can then carry the browser to a different host. Comparing the final host with your list of permitted domains catches that case, and this re-check belongs in the code that handles the call. It complements a network-layer restriction enforcing the same list. Together they form the domain allowlist recommended for `navigate` in the browser use tool (`browser_toolset_20260801`).